A company's internal AI gateway has services in several languages, and each one fetches the list of Claude models while opting in to a beta. Every service passes the beta name straight to the ordinary Models call. That pattern ends with the SDKs for Claude API version `2026-10-21`.

The non-beta Models methods no longer take `betas` (spelled `Betas` in C# and Go, and `.addBeta()` in Java). Beta headers are now sent by calling the same methods on the beta namespace:

- Python, TypeScript, and Ruby: `client.beta.models`
- C# and Go: `client.Beta.Models`
- Java: `client.beta().models()`
- PHP: `$client->beta->models`

The method names stay the same, so a Python service changes `client.models.list(betas=[beta])` to `client.beta.models.list(betas=[beta])`. The beta methods return `BetaModelInfo` where the non-beta ones return `ModelInfo`, so type declarations need a check as well.